**Troubleshooting: finding the right reference for a Claude Mythos 5 question**

*"I searched for a Claude Mythos 5 system card and only found one that also names Claude Fable 5."*

That is the correct document. A system card records safety evaluations and deployment decisions, and Claude Mythos 5 shares its card with Claude Fable 5. The joint card treats both models and lives at https://www.anthropic.com/claude-fable-5-mythos-5-system-card. Note the host: it is on www.anthropic.com, while the model reference pages below are on platform.claude.com.

*"My configuration has two different strings for the same model."*

Claude Mythos 5 is `claude-mythos-5` on the Claude API, Microsoft Foundry and both Claude Models on Google Cloud offerings (Google managed and Anthropic managed). On Amazon Bedrock it is `anthropic.claude-mythos-5`. Two strings are therefore expected in a project that uses Bedrock alongside another platform. For the general rules on how model IDs, aliases and pinned snapshots work, read "Model IDs and versioning" at https://platform.claude.com/docs/en/about-claude/models/model-ids-and-versions.

*"A newer Mythos model exists. Is Claude Mythos 5 going away?"*

Claude Mythos 5.2 is the current Mythos model, yet Claude Mythos 5 has the status Active (verification required), with retirement not sooner than June 9, 2027. To check where it or any other Claude model stands, open "Model deprecations" at https://platform.claude.com/docs/en/about-claude/model-deprecations. That page covers all Claude models, giving each one's lifecycle status along with its retirement commitments.